**Reviewing a PR that indexes `outputs[0]` the moment a dream leaves `pending`. Safe?**

Ask for a change. In Claude Managed Agents, a dream (a research-preview job that rebuilds a memory store) can be `running` while its `outputs` array is still empty. The output store's ID shows up shortly after the status flips, once the workflow has cloned the input store, so the PR's code can hit that brief gap.

Check the array before reading it, as in this Python fragment:

```python
dream = client.beta.dreams.retrieve(dream.id)
if dream.outputs:
    print(dream.outputs[0])
```

The field is named `Outputs` in C# and Go. If the code needs the finished contents and not only the ID, it should wait for `completed`, when the store is fully populated.